**We have two kinds of customers: app users and companies that resell-buy API access from us. How does the create call for a Claude API user profile differ?**

Only `access_type` changes. A user profile is the record that lets Anthropic separate one end customer's traffic from everyone else's. For a company that buys Claude API access from you, pass `access_type="passthrough"` explicitly. In the Anthropic Python SDK:

```python
client = anthropic.Anthropic()

profile = client.user_profiles.create(
    access_type="passthrough",
    external_user_details={"reference_id": "cust-8f2a1c", "country": "US"},
)

print(profile.id)
```

The new ID is in `profile.id`. For someone who uses your product, drop the `access_type` argument altogether, and the API creates an `application` user profile, which is the default. Here `reference_id` is your own identifier for the customer, and `country` is the customer's country.